Jonas can't work out why his application's trace and Anthropic's server-side steps aren't lining up, and he is about to put a proxy in front of his script just to read outgoing headers. The `anthropic` Python SDK can show him the `traceparent` header, the value that links the SDK's OpenTelemetry span to the Claude API's span, through `with_raw_response`:

```python
raw = client.messages.with_raw_response.create(
    model="claude-sonnet-5-5",
    max_tokens=100,
    messages=[{"role": "user", "content": "In one word, what is the capital of France?"}],
)
message = raw.parse()
print(message.content[0].text)
print(raw.http_response.request.headers["traceparent"])
```

`raw.parse()` returns the message, and the request's headers hold the value the SDK attached. The wrapper is only for viewing the header, since a plain `client.messages.create()` produces the same span. This tracing is in beta.